**I've built LLM pipelines before, and my guess is that output formatting mattered to bunq as much as reasoning did. Is that right?**

Yes. According to Anthropic's bunq customer story, the neobank was looking for an AI model that combined sophisticated reasoning with absolute precision, and structured output was a large part of that precision. bunq's automations depend on machine-readable results, and a single JSON formatting error could break entire workflows. A model that planned investigations well but produced malformed output would not have met the requirement. bunq uses Claude to generate structured outputs, such as error-free JSON, which the story describes as essential for its backend automations.